Lucia, who owns a tax office's organization in Claude for Government, hopes to give her call center staff their own version of **Organization instructions**. She chooses the call center's directory group in the scope bar on the Config page and finds that she can't set it for them.

Four settings can be set at the tenant and organization levels but not at either group level (tenant-wide group settings or organization group settings):

* **Organization instructions**
* **Organization Analytics connector**
* **Analytics API**
* **Tenant usage keys**

Settings that only a tenant administrator can set also can't be set for a group. Asking the tenant administrator for a tenant-wide group value wouldn't help, since that level is excluded too. Lucia sets **Organization instructions** at the organization level instead.